**Q: I'm adding cost tracking to our Claude integration, and my data model assumes one assistant turn is always one API request. Does that hold if we switch on resumable responses?**

No. With Resumable Messages, a beta feature of the Claude Messages API (beta header `resumption-2026-10-08`), one turn can be spread across several requests. A response pauses at `max_tokens` or the server timeout and returns a token in `stop_details.resumption`, and a later request resumes the same turn. Your tracker should allow many requests per turn.

Billing for those requests has its own documentation, the Resumable Messages pricing page, which explains how the requests of a turn are billed:

https://platform.claude.com/docs/en/build-with-claude/resumption-pricing

Take the billing rules from that page before you write the cost calculation for resumed turns.